`enforceConsoleSignInOrgList`, which limits Claude Console sign-in in Claude Desktop on 3P to the Required organization list, needs two steps before it is turned on. Add the Claude Console organization's ID to the list, because the Claude organization's ID does not cover it. Update all devices, because an earlier version ignores the key and on Linux can reject the whole file. People with a key saved by an earlier version must then sign in again. An unreadable value counts as on, and a `[]` or unreadable list then allows no organization.